**I thought any new log signing key shows up in `/keys` ahead of time and replaces the old one. Is that always how it goes?**

No, that describes a planned rotation only. Anthropic can also add a signing key alongside the current one in the Access Transparency transparency log, a beta feature of the Compliance API. For such an added key, the `log_keys` array from `GET /v1/compliance/transparency_log/keys` lists it after it has begun signing.

The `ml_dsa_65` key with hash `acf4766b` is an example. It signs beside the ECDSA key `1dff5fe4` from February 5, 2027, and `log_keys` includes it once it starts. For advance notice, watch Anthropic's published key fingerprints, where a planned new key is announced at least 30 days before its first checkpoint.